**Allowing MCP servers on custom ports in Claude Code**

A remote MCP server listening on port 8443 can be allowed alone with `https://mcp.example.com:8443/*`. If the port may vary, `https://mcp.example.com:*/*` accepts all of them, 443 among them, and `http://localhost:*/*` does the same for local development servers on localhost. A wildcard scheme is narrower than it might look: `*://mcp.example.com/*` accepts every scheme, but only on that scheme's default port. Each of these strings is the value of a `serverUrl` entry in Claude Code's `allowedMcpServers` list.

```json
{ "serverUrl": "http://localhost:*/*" }
```